**Any Claude user** and **Test users only** are the **Who can link** options for opening an organization-only Sign in with Claude app (beta) to other people. The first is offered when Anthropic has approved the app, and it requires the homepage to be on a proven domain. The second is offered when the app has no approval: add up to 10 members under **Test users** before saving, then publish the app. Opening the app can cut off your Claude Console organization's members until Anthropic approves it.